**"Remote Control was turned off by your organization's policy"**

This Claude Code message reports a policy change in the middle of a connection. Remote Control is the feature that links claude.ai/code or the Claude mobile app to a Claude Code session running on your own machine. When the message appears, a session was connected, your organization's policy stopped allowing Remote Control during that time, and Claude Code responded by disconnecting it.